**Q: If I tell the commercial-legal nda-review skill that the triage is going to a company-wide list, it just adds a privileged header and I'm covered, right?**

No, and the skill is written to prevent exactly that. In Anthropic's claude-for-legal repository, nda-review treats a company-wide list as outside the privilege circle, meaning a destination that waives the protection. When a destination looks outside the circle, Claude is told to flag it and offer three options: (a) the privileged version for legal only, (b) a sanitized version for the broader channel, or (c) both. The instruction is explicit: "don't silently apply a privileged header and then help paste it somewhere the header won't protect it."